A learner looking for an introduction to Claude Code and an explanation of how it operates has two lessons to take on Claude Academy: "What is Claude Code?" and, after it, "How Claude Code works". The pair sits at the start of the Claude Code 101 course and makes up its first part, which is also titled "What is Claude Code?".